`via_entitlement_leg` is a boolean inside the `authorization_basis` object of the Compliance API's `ccr_agent_proxy_credential_created` activity, the event recorded when a Claude Code agent proxy credential is created. A value of true means that the actor's permission came from a custom role assigned in Roles & permissions. A value of false means that it came from a built-in Owner or Admin role. The field is also false when `via_account_assignment` is true, which is the case where the actor was directly assigned as a Slack channel manager.